# Technique: test a Claude Managed Agents config against the job's own sentence

A quick way to find holes in an agent config is to cut the job description into clauses and ask what each one requires. Take this job for an agent on Claude Managed Agents:

> "Search the web for the framework's latest deprecations, compare them with `usage.csv`, fix the affected calls in our repo, and open a PR."

| Clause | What it requires |
|---|---|
| Search the web | `web_search` set to `enabled: true` |
| Compare with `usage.csv` | The file mounted into the session |
| Fix calls in our repo | A `github_repository` mount and its `authorization_token` |
| Open a PR | The GitHub MCP server and its credential |

The draft config has both web tools off, so the first row fails. The toolset `agent_toolset_20260401` needs this change:

```
configs: [{name: web_fetch, enabled: false}, {name: web_search, enabled: true}]
```

Enabling the tool covers only half of that clause. If the environment uses `limited` networking and `allowed_hosts` names no hosts, `web_search` comes back with no result, so the framework's sites must be listed there. Every other external host in the job gets the same reachability check.

The last row is easy to miss. A repository mount gives filesystem access and nothing more. The agent edits there and pushes its branch with `bash`, but the pull request itself comes from the GitHub MCP server's `create_pull_request` tool.

Finish by asking whether "done" can be verified; here, an open PR that removes each deprecated call is checkable. A verb without an enabled tool or MCP server, or a server or mount without its credential, means the config is under-resourced and should be fixed before it runs.